**Invoice-extraction run gave poor output. Where do I start digging?**

*About 300 invoices went through a dynamic workflow run on Claude Managed Agents (beta), and the totals are off. I'd rather not pay for anything yet.*

Begin with the material that takes no paid turn. Open the run's `workflow_run.created` event and list its phases. Then go through the run's threads: read each one's first input, the `agent.thread_message_received` event on its own stream, and read the `system` on the thread's `agent` wherever the workflow defined that agent. Together these show how the invoices were split up and what each thread was first told. This is only step one. Before you edit the agent or your code, read the workflow itself, which means asking the agent to print it in a paid turn.